Deciding between powerful Claude models such as Opus and Fable may require a team's own tests. Anthropic advised on July 24, 2026 that organizations try the models on real workloads or on custom evaluations, usually problems curated from production, scored against team-defined success criteria and including hard tasks that current tools fall short on. The advice applies when a standard benchmark, meaning a pre-determined set of tasks or scenarios with known solutions, is almost entirely solvable by the models. Benchmarks can otherwise give directional guidance across model classes and providers, but this near-complete solving is a limit known as saturation.